**Coming from RAG pipelines where I always ran my own splitter. With Claude API citations, who does the chunking, me or the API?**

That depends on the document type you send. A chunk is a unit of the document that Claude can cite, and the three types produce chunks differently.

For plain text, the API splits the text into sentences automatically. For a PDF there is one extra step first: the API extracts the text from the file and then divides that text into sentences. In both cases you can skip your own splitter.

Custom content is the exception. It receives no additional chunking, so each text block you place in the document's `content` list stays a single chunk, the smallest unit Claude can cite. Keep your splitter for that type if you want to set the boundaries yourself.